**The generic 401 for a failed Claude Tag token**

A generic 401 is the response a service gives when a Claude Tag identity token fails verification. The token is the signed JWT that Claude presents through Federated agent access, and it must pass five checks: signature, issuer, audience, expiry and subject. Failing any one of them means the service rejects the token. The 401 response must not echo the token back.